**Previewing your own camera without a user canvas**

A Windows app on the Zoom Video SDK can render a preview of its own camera without subscribing to a user's canvas, though the option applies to self video only and not to remote participants. Transmission begins with `startVideo()`, and the preview is drawn by a second call that takes a window handle, an aspect and a resolution:

```cpp
videoHelper->startVideoCanvasPreview(selfVideoHwnd, aspect, resolution);
```

In the Zoom plugin's `video-sdk/windows` skill this is Option B, Video Preview, and `videoHelper` is the `IZoomVideoSDKVideoHelper*` returned by `sdk->getVideoHelper()`.